**Usage records with gaps and odd names**

Gabriel builds an internal dashboard showing how each engineer uses the coding assistant. One engineer's data vanishes for days, and another's records arrive under a name that matches nobody. He asks whether the feed can be treated as complete.

It can't. The feed is Claude Code's OpenTelemetry export, which sends metrics and logs to the collector configured in the Enterprise Admin Console. A developer can still stop the export on their own computer, for example with a very short export timeout. A developer can also change the identity that the export sends, so the name on a record isn't proof of who ran the session.

Gabriel can keep the export for his dashboard, as long as he reads it knowing that developers can interrupt or alter it. If he needs a log of each model request, an LLM gateway is the tool for that.